**Groups in agent view**

`Ready for review`, `Needs input`, `Working` and `Completed` are groups in Claude Code's agent view, the research-preview screen opened with `claude agents`. The first two sit above the other two so that sessions needing input are at the top. The group names don't map one-to-one to session states. A session moves to `Ready for review` when it has an open pull request that needs review or has failing checks, and `Completed` collects finished, failed and stopped sessions together.